Reviewing an eval of a Claude app that summarizes appliance manuals, a developer sees that most input PDFs display inside the report while a few appear only as links. The linked ones are the thick, image-heavy manuals, and he suspects that his runner wrote broken paths for them.

File size is the likelier cause. In the claude-api skill's build-eval workflow, the full viewer, `build-report.mjs`, inlines attachment files under about 2 MB into `report.html`. Larger files stay as download links. An attachment is an entry with a `kind` and a `ref` path that points the report to an artifact file.

A 600 KB quick-start guide is thus embedded in the page, and a 9 MB service manual is offered for download. He checks the sizes of the linked files before touching the runner. The threshold concerns the full viewer, because `build-report-lite.mjs` does not render attachments of any size.